An operations engineer for a grocery-delivery app has staging and production Google Cloud projects open side by side. He entered production's ID on Anthropic's site, but he'd like to try the commands in staging first and trim a permission while he's there.

Neither move produces what the link needs. After you enter an account's ID in Anthropic's Verification Portal, the portal shows the setup for that account. Run it in the account that you entered, and run it exactly as shown, because verification checks for exactly that setup. Commands run in staging grant nothing in production, and an edited version no longer matches what is checked.

The rule is the same for an AWS account and an Azure subscription. For his Google Cloud project, the unmodified setup gives Anthropic read-only access to the project's basic details and its IAM policy. When it finishes, he clicks **I've granted access**.